**I'm new to this demo. Am I right that the executive-briefing skill actually encourages Claude to use lots of bullet points?**

That's right. Using bullet points liberally is one of five things on the "Do" list in the style guidelines of the executive-briefing skill, which belongs to the research agent in Anthropic's claude-agent-sdk-demos repository and turns research findings into briefings for executives. The other four tell Claude to use numbers and metrics where possible, to keep sentences short and direct, to highlight decisions that need to be made, and to include clear next steps with owners.